**How many ways are there to handle certificates for a Claude Enterprise MCP tunnel on Kubernetes, and where do I pick one?**

There are three, and you choose in the `certificates` block of the Helm chart's `values.yaml`. The tunnel stack's proxy needs a server certificate from a certificate authority (CA) that the tunnel trusts, and each option supplies it through a different key that names a Kubernetes Secret:

* Setup token: `setupTokenSecret: tunnel-setup`
* Your own CA: `caSecret: tunnel-ca`
* Your own server certificate: `serverCertSecret: tunnel-tls`

A starting file for the setup token option contains this block:

```yaml
certificates:
  setupTokenSecret: tunnel-setup
```

For either of the other two options, replace that whole block with one that holds the matching key. The setup token path adds its CA through the tunnel certificate API, which is in beta.